**Does the timeout clock start when the request is sent?**

*I always assumed that a timeout measures only the time on the wire. Yet during traffic spikes my Ruby app raises `Anthropic::Errors::APITimeoutError` on Claude calls that are normally quick.*

Waiting for a connection counts too. Each `Anthropic::Client` in the Anthropic Ruby SDK has a pool of HTTP connections, 99 by default. When every available connection is checked out, further requests wait for one to become available, and that queue time counts toward the request timeout.

Take a call made with `request_options: {timeout: 5}`. If it spends 4 seconds queued for a connection, only 1 second of its timeout remains. Queueing is therefore one possible cause of your errors. Check whether your spikes put more concurrent requests on one client than its pool holds.